"Email updates from Anthropic," the Claude Enterprise setting that governs Anthropic's emails about new features, tips, and occasional offers, does not cover everyone in the organization. Updates sent to Owners and Primary Owners are unaffected by it. Members with a custom role are affected, and that holds even when the role includes Owner access. The setting also leaves alone the emails that Owners, Primary Owners, and admins receive about running the organization.